**We run on Claude Sonnet 4.6 and want to add desktop control. What tool type and header should the request carry?**

Declare `computer_20251124` and send the `computer-use-2025-11-24` beta header on every request. Claude Sonnet 4.6 supports computer use only through that beta version.

```json
{
  "type": "computer_20251124",
  "name": "computer",
  "display_width_px": 1024,
  "display_height_px": 768,
  "display_number": 1
}
```

The same version and header serve Claude Fable 5.1, Claude Mythos 5.1, Claude Fable 5, Claude Mythos 5, Claude Opus 5, Claude Sonnet 5, Claude Opus 4.8, Claude Opus 4.7, Claude Opus 4.6 and Claude Opus 4.5. If you consider switching among them, note that Claude Opus 4.5 is deprecated on Anthropic-operated platforms; the Model deprecations page gives its retirement date and recommended replacement.